Two authors of Model Context Protocol (MCP) proposals compare notes. Sofia's proposal was pushed back because the Core Maintainer meeting had no room left on its agenda. Arjun's was sent back to him for a significant rewrite. Both want to know whether they have lost their place in line.

The answer lies in the readiness date recorded in the SEP review queue, the list of specification proposals awaiting review. Within the same review type and roadmap alignment, the proposal with the oldest readiness date comes first on an agenda.

A proposal deferred only because the agenda was full keeps its readiness date, so Sofia's waiting time still counts. A proposal returned for substantive revision receives a new readiness date when it is resubmitted, so Arjun's will rank behind comparable proposals that have older dates.